**Q: Can I ask Claude in the desktop app to show my saved Claude in Chrome shortcuts and run one? I remember it doing that before.**

**A:** Your memory fits older versions, but that ability was taken out. Claude Desktop v4.16336.0, released on 2026-11-03, removed the tools that let Claude list and start the shortcuts saved in the Claude in Chrome extension. Both actions went away together in that release: Claude lost the tool for listing the saved shortcuts and the tool for starting one. If a prompt of yours tells Claude Desktop to launch a Claude in Chrome shortcut, it depends on tools that this version no longer has.